**Q: The Databases on AWS plugin has a "Verified" label. That means Anthropic built it, right?**

That isn't what the label says. On the Claude marketplace, Verified is a developer tier, and the Databases on AWS plugin carries it. The marketplace explains the tier this way: "Verified plugins come from developers whose identity Anthropic has verified." The statement is about who the developer is, and Anthropic's role in it is checking that identity. Reading the label as "made by Anthropic" goes further than the definition does. For Databases on AWS, the Verified tier tells you that the plugin comes from a developer whose identity Anthropic has confirmed.